**Reference card: Enterprise Admin API scopes that reach further than their names suggest**

Before a scope is added to an Enterprise Admin API key, it helps to know the full extent of what it allows. Four areas include something the name does not show.

**Project tags (beta): private projects are included.** `read:project_tags` reads tags, their value lists, and the tags on each project. `write:project_tags` adds values to a tag's list and sets or removes tags on projects. Each works on projects throughout the organization, private ones too.

**Plugins API: personal plugins can be deleted.** A key with `write:plugins` uploads plugins and versions, picks the version that members are served, and changes installation settings. Its power to delete plugins extends to members' personal plugins. The read side, `read:plugins`, goes beyond plugins and their settings to downloading plugin files.

**Claude Academy: email addresses come along.** Enrollment data read with `read:academy` contains members' email addresses.

**Claude Tag API: credentials can be changed.** Claude Tag is Claude acting as a teammate in Slack. Its Bundles are named sets of access, for example connectors and repositories, that Claude can use in a channel or workspace. `write:claude_tag` changes a Bundle's credentials as well as its instructions, repositories, plugins, and domains. It also sets up and removes channels, changes settings, and attaches and detaches Bundles. A tool that only displays Slack settings and Bundles needs just `read:claude_tag`.